**I figured I could edit the `usage_tier` spend limit like any other, and watch `updated_at` to catch changes. Does that work?**

Neither part works. In the Claude API's spend limit schema, the `usage_tier` scope stands for the monthly spend cap that Anthropic sets for a Claude Console organization from its usage tier, or a higher cap that Anthropic granted the organization. It is read-only.

Its `created_at` and `updated_at` values are both the organization's creation time. As a result, `amount` can change while `updated_at` stays the same, so detect changes by comparing `amount` itself. The type is listed among the `scope` and `source` variants of List Effective Spend Limits (`GET /v1/organizations/spend_limits/effective`), although that endpoint supports Claude Enterprise organizations only and not Claude Console organizations.